Kenji is building a member directory screen with Next and Previous buttons for his company's internal portal. His first draft sends a page number to the API, the way his other backends work.

The Claude API's List Users endpoint, `GET /v1/organizations/users`, has no page-number parameter among its options. It pages with cursors, meaning that a request names an object by ID and receives the results beside it. Sending `after_id` returns the page immediately after that object, which suits the Next button. Sending `before_id` returns the page immediately before it, which suits Previous.

```bash
curl "https://api.anthropic.com/v1/organizations/users?after_id=user_01WxYzAbCdEfGhJkMnPqRsTu" \
    -H 'anthropic-version: 2026-10-21' \
    -H "Authorization: Bearer $ANTHROPIC_API_KEY"
```

Both parameters are optional strings. Each response supplies the IDs he needs: `last_id` for moving forward and `first_id` for moving back.